**Q: Strange one. Claude wrote a concluding paragraph after its code block, but it vanished when I printed the prose from the Cookbook's `extract_code_and_response` function. Where did it go?**

The function leaves it out. In the Claude Cookbook recipe "Using Haiku as a sub-agent" (March 13, 2024), this Python helper splits a Claude response using `<code>` and `</code>` tags. Once both tags are found, it builds the prose from this line, where `start_index` is the position of the opening `<code>` tag:

```python
non_code_response = response[:start_index].strip()
```

That slice ends where `<code>` begins, so only the text before the code is returned. Anything after `</code>`, such as your concluding paragraph, is in neither return value. It is still in the original response string that you passed to the function.